**Q: We're handing the primary owner role to someone else next month. I figured the Admin API key our current one created dies with the handover, so should I expect 401s?**

The handover alone won't cause them. An Enterprise Admin API key with the `write:members` scope keeps working after its creator changes role, and also after that person leaves the Claude Enterprise organization. Calls such as the beta sign-out request, `POST /v1/organizations/users/{user_id}/sign_out`, carry on as before.

If you want the old key gone, someone has to delete it. Look in the **Keys** section of the API settings page in claude.ai (**API** under **Organization settings**), or on the API keys page of admin.claude.com if it isn't listed there. A deleted key then gets a 401 from the sign-out endpoint.